A response carrying `` `tool_result` blocks must come before other content `` means that the Claude Messages API refused the request before calling Claude. The status is 400 and the type is `invalid_request_error`. Its cause is content, such as text or an image, placed ahead of an async tool's late result, a `tool_result` that follows the call's running result. Batch processing differs because it doesn't support async tools: there, a request with the wait tool or a `tool_result` block's `status` field ends with an `errored` result instead of a 400 error.